As you put more MCP servers behind a single tunnel in Claude Enterprise, the number of routes can pass the tunnel's route limit. To get back under it, delete routes or relocate some to a different tunnel. Your Anthropic account team is the contact for questions about the limit itself. The tunnel client reports this condition in its log with the text `exceeds limit 100`.